Raising the token limit and inspecting a refusal are two follow-up actions, each tied to its own stop reason in the Claude API's beta Rust SDK (the `anthropic` crate). Text that was cut off arrives with `Some(StopReason::MaxTokens)` in `message.stop_reason`, and the fix is a bigger `max_tokens`, the third argument of `MessageCreateParams::new`. A refused request arrives with `Some(StopReason::Refusal)`, and the place to look next is `message.stop_details`.

```rust
match message.stop_reason {
    Some(StopReason::MaxTokens) => eprintln!("Cut off: raise max_tokens"),
    Some(StopReason::Refusal) => eprintln!("Refused: {:?}", message.stop_details),
    _ => {}
}
```